Owen leads product for a firm that sells booking tools to dental clinics. His CEO keeps sending headlines about the topic the whole industry is discussing and asks why the team is not building for it.

Advice on this appears in the competitive-brief skill of Anthropic's product-management plugin (repository anthropics/knowledge-work-plugins). The skill says to test market trends against your own customer data, and it phrases the test as a question: "are YOUR customers asking for this or experiencing this change?" It also says to be wary of "trend of the year" hype cycles. The reason it gives is that many trends that dominate industry conversation do not materially affect your customers for years.

Owen's next step is to check what his clinics have requested and whether they are experiencing the change, then bring that evidence to the CEO.